**Telling two kinds of outside caller apart**

A cloud engineer's report lumps every external workload into one bucket, and he cannot tell which identity made which call. Records from the Claude Compliance API's `GET /v1/compliance/activities` distinguish two cases in the `actor` object, under names that are easy to confuse.

`federated_identity_actor` is an external workload that authenticated with a verified OIDC token. It carries claims verified from the presented JWT: `issuer`, `subject` and an optional `audience` array.

`federated_actor` is an external identity asserted by a trusted provider, either a cloud-provider gateway or a customer-registered federation issuer. It acts without an Anthropic-provisioned account or service account. Its `provider` object has a `type` of `aws`, `azure`, `gcp` or `oidc`, and the AWS form includes `account_id` and `signed_principal`.

He groups the first kind by `issuer` and `subject`, and the second by `provider`.